**Getting plain-language help inside a spreadsheet**

Someone who wants to understand, repair or build on a workbook by describing the task in ordinary words needs an assistant that sees more than one sheet. Tabs link to each other, formulas depend on other cells, and the assistant has to follow those relationships across the file. The Anthropic product for this is Claude for Excel, a sidebar able to read all tabs, all formulas and the links between cells. Any paid plan includes it.